**Reference card: noise floor of a pass-rate in a Claude app eval**

*Terms.* An eval runs a Claude-powered app on `n` input cases, `reps` times each, and grades the outputs. For a pass-rate, the noise floor is roughly `1/sqrt(n·reps)`. Hill-climbing means making round after round of changes and scoring each against the eval.

| Cases (`n`) | `reps` | Product | Approximate noise |
|---|---|---|---|
| 15 | 1 | 15 | ±26 points |
| 25 | 2 | 50 | ±14 points |
| 50 | 2 | 100 | ±10 points |
| 20 | 5 | 100 | ±10 points |
| 100 | 4 | 400 | ±5 points |

```python
from math import sqrt

def noise_points(n, reps):
    return 100 / sqrt(n * reps)

print(round(noise_points(25, 2)))  # 14
```

*Reading the table.* Only the product enters the formula, which is why the third and fourth rows match. Cutting the noise in half takes four times the product.

*Bounds on `n`.* A first eval aims for fifteen to a hundred inputs. Below fifteen, one flaky case swings the score. Well above a hundred, the app's owner will not review every case, and their sign-off loses its point. The set can grow later.

*When hill-climbing is already planned.* Reviewability is then only one of two tests. Put the noise figure beside the improvement that the developer would act on, and do it before any rounds are paid for. Learning several rounds in that the eval was too coarse to show the win is the costly way to find out.

*Budgeting.* Choose cases and reps in the same decision. Fifty-plus inputs with a random held-out slice is one route to a given resolution, and a smaller set with more reps is another.